**Prefix check test results at a glance**

The prefix check test alters `system` in a conversation with thinking, then sends it to the same model, such as Claude Sonnet 5.5, with the beta header `thinking-binding-controls-2026-08-01` and `prefix_mismatch_behavior` unset.

| Response | Meaning |
| --- | --- |
| 400 error saying `bound to a different conversation` | The error case |
| 200 with `thinking_mismatch_allowed` entries in `input_transformations` | The no-error case; those blocks reached Claude |
| 200 with empty `input_transformations` | No block failed, so nothing is shown |

After an empty array, check that the conversation holds a thinking block from that model.